**Parallel tool use is supposedly the default on the Claude API, so surely my system prompt doesn't need to mention it?**

Sometimes it does. Claude 4 and later models make parallel tool calls by default when a request benefits from multiple tools, yet weak prompting remains a common reason the calls don't appear: default prompting might not be sufficient. The fix is this stronger system prompt:

```text
<use_parallel_tool_calls>
For maximum efficiency, whenever you perform multiple independent operations, invoke all relevant tools simultaneously rather than sequentially. Prioritize calling tools in parallel whenever possible. For example, when reading 3 files, run 3 tool calls in parallel to read all 3 files into context at the same time. When running multiple read-only commands like `ls` or `list_dir`, always run all of the commands in parallel. Err on the side of maximizing parallel tool calls rather than running too many tools sequentially.
</use_parallel_tool_calls>
```

Also confirm that all tool results from a turn return in one user message, since misformatted history is the most common cause.